Claude Cookbooks is a GitHub repository published under the name anthropics/claude-cookbooks. Its CLAUDE.md file describes it as "A collection of Jupyter notebooks and Python examples for building with the Claude API." The material therefore comes in two forms, notebooks and Python example code, and both are aimed at developers who are building on the Claude API.